**Q: Speed matters more than budget for our live coding assistant. Do I have to leave Claude Opus 5.5 for a different model to get output sooner?**

Not necessarily. Look at fast mode, a Claude Platform feature that delivers faster output from Claude Opus 5.5 (`claude-opus-5-5`) itself.

The tradeoff is cost. Fast mode comes at premium pricing, so don't estimate it with the standard Claude Opus 5.5 base rates of $4 per million input tokens and $20 per million output tokens; check the fast mode rates before you commit.

One more point for planning: Claude Opus 5.5 is a legacy model. It remains available, but Anthropic suggests considering a migration to Claude Opus 5.6, the current Opus model.